**What goes in `to` and `id` when importing Claude Tag resources**

> For a Terraform import I just copy the channel ID out of Slack, yeah?

No, imports take Claude Tag's IDs instead of Slack's. For a channel, `to` is an `anthropic_beta_claude_tag_slack_channel` address and `id` is the channel's `slch_` ID:

```hcl
import {
  to = anthropic_beta_claude_tag_slack_channel.incidents
  id = "slch_011CZkZmRt4vNq8sHbYw2KdX"
}
```

A workspace follows the same pattern, pairing an `anthropic_beta_claude_tag_slack_workspace` address with the `slws_` ID returned by List Slack Workspaces. Claude Tag holds Claude's settings in Slack, and Anthropic's Terraform provider reaches it through the Claude Tag API, a beta for Claude Enterprise organizations only.